Combining a start date with two event kinds takes three query parameters in one cURL call to Anthropic's Compliance API. The command below asks the Activity Feed for every file upload and every chat creation at or after midnight UTC on April 1, 2026.

```bash
curl --fail-with-body -sS -G \
  "https://api.anthropic.com/v1/compliance/activities" \
  --data-urlencode "activity_types[]=claude_file_uploaded" \
  --data-urlencode "activity_types[]=claude_chat_created" \
  --data-urlencode "created_at.gte=2026-04-01T00:00:00Z" \
  -H "x-api-key: $ANTHROPIC_COMPLIANCE_ACCESS_KEY" \
  -H "anthropic-version: 2026-10-21"
```

The date bound is `created_at.gte`, and the repeated parameter, one per type, is `activity_types[]`.